**How to turn on Auto in unified Claude**

Auto is the model router in the new unified Claude experience: it picks a model and effort level for each new chat. It is a beta for Enterprise plan organizations and isn't offered to all of them.

**Before you start**

- Know what changes. Enabling Auto gives members access to Haiku 5.5, Sonnet 5.5, and Opus 5.5 in unified Claude, and it overrides the model and effort entitlements that the role or organization has on those three models. Entitlements for other models and for Claude Code stay as they are.
- Check Efficient mode. It can't be on for the whole organization together with Auto, so turn it off and save first. Members whose role has Efficient mode on won't get Auto.

**Steps**

1. Find the setting "Auto model for unified Chat and Cowork."
2. Pick the scope: "Default for whole organization," or "Default for specific roles" followed by your custom roles.
3. Save your changes.

**Starting small**

For a limited group of members, enable Auto on a custom role. If you have none yet, create the role and add members to it before you enable Auto. To try the router as an admin before members see it, choose "Owners and Admins only." You can also choose "Default for specific roles" and select Owners, Admins, or both.

**What members see afterward**

Auto shows up in the model picker for everyone in scope and becomes their default. It doesn't lock them in: any other model they have access to remains available to choose.